Claude Opus 5 runs the checks for Claude Tag tasks that use a member's personal connectors, the ones an individual set up in their own account. The checks use it whichever model the member's Slack thread runs on. On the Enterprise plan, keep Claude Opus 5 turned on under **Model access** on the **Models** page (`claude.ai/admin-settings/models`), even if no scope's **Model** setting names it. While it is off, Claude declines those tasks.